`PresentationRefused` is what an enrich hook raises in anthropics/commerce-agents when a component has nothing left to show. An enrich hook is the function that joins server-side facts into a presentation tool's call. It drops any ids without provenance and appends a note that names the dropped ids. If that removes everything, it raises `PresentationRefused`. The result comes back in one of two forms: a held call when the refusal names a gate, and an error otherwise.